During a pairing session, Lena notices that her new colleague's Claude Code chat panel in VS Code looks different from hers. The list of sessions is laid out differently too. She wonders whether one of their installations is broken.

A likely cause is the **New Look** setting of the Claude Code VS Code extension, whose full name is `claudeCode.newLook`. It changes the design of two things: the chat panel and the sessions list.

Its default depends on installation history. New Look is on by default for people who first installed the extension at version 2.1.339 or later in an up-to-date VS Code desktop app. Lena's colleague installed the extension for the first time this week under those conditions, while Lena first installed an older version. If she wants matching screens, either of them can change `claudeCode.newLook` in VS Code's settings.